A translation helper for restaurant menus has a staging copy that contractors use and a production copy that diners rely on, both on Google Cloud. When the contract ends, the owner wants to shut off staging's access to the Claude API while the live menus keep working.

Anthropic's Workload Identity Federation (WIF) allows this when each environment has a federation rule of its own. A federation rule states which Google identity tokens can be exchanged for a short-lived Claude API access token. Add one rule for staging and a separate one for production, each with its own `match` block. Revoking the staging rule then leaves the production rule unaffected.

No second federation issuer is needed. The one Google issuer, `https://accounts.google.com`, covers every Google Cloud surface, and both rules can refer to it through `issuer_id`.